A property-management platform provisions a fresh Claude Platform compartment for each apartment building it onboards, so that tenant-messaging costs stay separate. One morning the provisioning job fails with a `400` error and the message `Workspace limit reached`.

Those compartments are workspaces, and an organization can have up to 1,000 of them by default. Creating another at the limit returns exactly that error. Two kinds are left out of the count: archived workspaces and the organization's default workspace. The developer therefore has two routes. Archiving the workspaces of buildings that have left the platform takes them out of the count and makes room for new ones. If the company really needs more than 1,000 active workspaces, it has to contact its account team.